**Running Claude Code from a script. Any way to give all subagents one extra instruction without editing each file?**

Yes. In non-interactive mode (`claude -p`), pass `--append-subagent-system-prompt` with your text:

```bash
claude -p --append-subagent-system-prompt "Keep summaries short." "Review my changes"
```

Claude Code appends the text to the end of every subagent's system prompt, and nested subagents get it too. The one exception is a forked subagent, which reuses the conversation's own prompt and therefore doesn't receive the appended text.

Check your version first, since the flag requires Claude Code v2.1.205 or later. For text too long for the command line, `--append-subagent-system-prompt-file` takes a file path instead, on v2.1.261 or later.